**Default tool state in `BetaAbstractComputerToolset20260801`**

`BetaAbstractComputerToolset20260801`, the beta class for the computer use tool in the Claude Python and TypeScript SDKs, covers 17 tools. Every tool that your subclass implements is on by default. A tool you do not implement is sent to the API as disabled. A driver that implements only `screenshot`, `cursor_position`, `left_click`, `type`, and `key`, for example, has those five on and the other twelve disabled.